Marta runs IT for a logistics firm with several hundred laptops. She wants Claude Desktop to behave the same way on every one of them, and walking from desk to desk to click through settings is out of the question.

Claude Desktop's MDM delivery model covers this. MDM (mobile device management) is the tooling that pushes settings to managed computers, such as Jamf, Intune, Group Policy, or any other MDM. Marta authors a full configuration inside the Claude Desktop app, exports it as a profile, and deploys that profile fleet-wide with the tool she already uses.

On this model the profile carries her organization's full configuration, and every device that the profile targets receives the same settings.